Searching email over the IMAP mail protocol, using various criteria, was one of the features released on 2025-08-01 in anthropics/claude-agent-sdk-demos. Developers received more than the search support itself, because examples of email searches and documentation were delivered with it. All of this arrived in version 1.0.0 of the repository's email-agent demo.